`files-api-2025-04-14` is the old beta header of the Claude Files API, the Claude Platform feature for uploading files and referencing them in messages. The Files API has since come out of beta, so the header is no longer needed. Ruby code that still sends it can be migrated to `client.files` in the Anthropic Ruby SDK, which works with no beta header on SDK 1.64.0 or later.